A recap you removed on purpose won't be found in the data you export from Claude. The export carries saved monthly recaps, Claude's summaries of your topics and activity on Free, Pro, Max, and Ultra plans, but it omits the ones you deleted. If you want a copy of a recap, export first, because the deletion can't be reversed. The control that removes them is "Delete stored reflections" at the bottom of the Reflect page; it leaves your chats in place.